**Q: I already installed Claude in Chrome, so Cowork should be able to fill out my web forms now, shouldn't it?**

Installing it is only the first of three steps. Cowork, the workspace in Claude, uses Claude in Chrome for browser work such as filling portal forms, and the connection between them is a connector that you have to turn on. Before you start the task:

1. Install Claude in Chrome.
2. Turn on the Claude in Chrome connector under **Settings > Connectors**.
3. Select it from the **Connectors** menu in your Cowork session.

With the install done, you still have the setting and the in-session selection left. Also log into the site whose forms you want filled, because Claude works within your authenticated session.